`/bootstrap` is one of six commands in the Claude for Microsoft 365 Install plugin, which provisions direct cloud access for the Claude Office add-in. The command builds the bootstrap endpoint. That endpoint covers three things: per-user MCP (Model Context Protocol) servers, skills, and dynamic config. The plugin is listed in the Claude marketplace on claude.com.